A new developer on a language-tutoring product clones the Java service, runs it, and gets a 401 error on the first request to Claude. A teammate runs identical code successfully and has never pasted a key anywhere.

Every call to the Claude API needs a credential, and the API answers 401 when the client has none. The Anthropic Java SDK doesn't require that credential to come from `apiKey()` or `authToken()`, or from their system properties and environment variables. Its `fromEnv()` method can also find one from a CLI sign-in or from Workload Identity Federation, which issues access tokens.

```java
AnthropicClient client = AnthropicOkHttpClient.fromEnv();
```

The teammate had signed in through the CLI earlier, so this line found a credential. The new developer can do the same and leave the code unchanged, or set `ANTHROPIC_API_KEY`.